**Questions and answers about AWS Context in the Claude marketplace**

*How does the AWS Context plugin describe itself?*
Its marketplace listing gives a single sentence: "Ground coding agents in your organization's knowledge with AWS Context: retrieve from your agent context graph, correct or extend it, and record sessions." The part before the colon states the goal, and the part after it lists the capabilities.

*Does the plugin only read from the agent context graph?*
No. Retrieval is the first capability that the listing names, but the second is correcting or extending the graph. By the listing's account, the organization's graph can therefore be both consulted and changed.

*What else is named besides work on the graph?*
Recording sessions is the third and last capability in the description.

*Which kind of agent is it meant for?*
Coding agents. The listing presents the plugin as a way to ground them in the knowledge of the organization that uses it.

*Did Anthropic make it?*
The maker is Amazon Web Services, as the line "Made by Amazon Web Services" states. Anthropic's name appears in a different role, in the "Anthropic verified" label that the listing carries.

*Where is it listed?*
AWS Context appears among the plugins of the Claude marketplace, at claude.com/marketplace/plugins/aws-context.